A newsroom's research bot runs on Claude Opus 5.5, Claude Sonnet 5.5 or Claude Fable 5, depending on the desk. Its developer wants reporters to see Claude's interim findings during async tool calls (Claude API calls that finish later) and skipped a sample tool because it appeared in another model's guide.

That sample, the send-to-user tool in the Prompting Claude Fable 5 guide, isn't specific to Claude Fable 5. For Claude Opus 5.5 and Claude Sonnet 5.5, each model's prompting guide has a part on user-facing progress updates.

A second measure is the recommended text for answering a `wait` call, such as `A result arrived.` Like the tool, it raises the chance that the application gets Claude's reply or report. It helps less on Claude Fable 5 than on the other models, and neither measure stops Claude from sometimes writing text and then calling `wait`.